**Q: Usage events from Claude for M365 use a hashed user value. That means they can't be linked to a person, correct?**

They can be linked by someone with the right information. When a user is signed in to Office, Claude for M365 adds three identifiers from Office to its usage events: the Entra ID tenant ID, the domain of the user's email address, and the hash that chat history is keyed to.

That hash has no salt, so anyone who knows a user's Entra ID object ID is able to match it to that user. With a Claude account sign-in, the events carry the account and organization IDs too.